A Claude Haiku 4.5 executor, meaning the model that carries out the task in the beta advisor tool, can take guidance from four Sonnet advisors: `claude-sonnet-5-6`, `claude-sonnet-5-5`, `claude-sonnet-5` and `claude-sonnet-4-6`. Within its own family it accepts a single advisor, `claude-haiku-5-5` (Claude Haiku 5.5). Claude Haiku 4.5 is absent from its own list of supported advisors, so it cannot be paired with itself.